Contradictory instructions end an outcome rather than prompting more revisions in Claude Managed Agents, a beta feature. An outcome pairs a description of the task with a rubric for the grader. When the two conflict, or the rubric does not apply to the deliverables for another reason, the session moves to `idle`. The `span.outcome_evaluation_end` event records this case with its `result` set to `failed`.